A second-grade teacher in a hurry has his adapted lesson and wonders why he is still being asked about reading assessments. The plan looks complete to him.

Anthropic's `k12-lesson-differentiation` skill explains the reason in its ELA reference. For grades K–5, Claude is told to ask specifically for ORF (oral reading fluency) scores, running records or phonics screener results, and not to treat this follow-up as optional, because the default tiered plan is a best guess. The reference calls it the highest-stakes formative assessment follow-up in ELA. Whether a below-level student has a decoding gap or a comprehension gap changes the entire scaffold approach, and in the reference's words, "Comprehension scaffolds built for a decoding-gap student waste instructional time." It considers that difference too consequential to leave unconfirmed when data may be available.